**Q: I've worked with patch-style APIs before. For Claude API environment work items, am I right that a metadata update merges, and that null removes a key?**

You are. Update Work Item, in the Claude API's beta Environments Work endpoints, updates a work item's metadata with merge semantics:

```
POST /v1/environments/{environment_id}/work/{work_id}
```

The `metadata` field of `BetaSelfHostedWorkUpdateRequest` is a patch. Setting a key to a string upserts it, meaning the key is added or its value is replaced. Setting a key to null deletes it. Omitting the `metadata` field preserves the existing metadata. This example, with placeholder key names, writes one key and deletes another:

```json
{"metadata": {"key_to_set": "value", "key_to_delete": null}}
```